**Q: My understanding is that Anthropic's knowledge-work engineering plugin can help with the chores we always postpone: tech debt, test plans and docs. Is that so?**

Yes, each of those has its own skill in the engineering plugin from anthropics/knowledge-work-plugins, a skill being domain knowledge that Claude uses automatically when relevant. The `tech-debt` skill identifies, categorizes and prioritizes technical debt, and it builds a remediation plan. The `testing-strategy` skill designs test strategies across unit, integration and e2e (end-to-end) coverage and creates test plans. The `documentation` skill writes and maintains technical documentation, namely READMEs, API docs, runbooks and onboarding guides.